A ramp limit on the Claude API caps how quickly an organization's token usage on a given model can grow. It exists alongside the ordinary rate limits on input tokens per minute (ITPM) and output tokens per minute (OTPM). After usage climbs sharply, requests can fail with a 429 error even though the organization is still under both of those limits. The increase doesn't have to be sustained: many requests sent within a few seconds can also be treated as a sharp increase.